# Decision guide: workspace settings for EFS customer-owned storage

Once your Amazon S3 bucket passes its test, a few choices shape how a workspace uses it under Enterprise Frontier Safeguards (EFS, in beta). Customer-owned storage means that the workspace's Sealed Safety Data lives in a bucket in your own cloud account.

**An existing workspace or a new one?**
This depends on whether Legacy Zero Data Retention (ZDR) applies. On Claude Platform on AWS, an organization with a Legacy ZDR arrangement that works in the Claude Console uses a new workspace, choosing the **Enterprise Frontier Safeguards** card and the bucket during creation. In the Admin API, attaching the bucket to a Legacy ZDR workspace moves it to EFS. If that request fails with a `message` saying the workspace can't move to your own storage, create a workspace that has the bucket attached from the start.

**Should the bucket also go under Safety Case and Transcript storage?**

| Platform | What to do in the Claude Console |
| --- | --- |
| Claude Platform on AWS | Select the bucket under **Safety Case and Transcript storage** as well. |
| Claude Platform | The setting is optional. You can select your bucket if it can receive Transcripts and Safety Cases. |

Leaving it empty on Claude Platform has a consequence: your team receives Safety Cases only if the organization has access to the Safety Cases API.

**Does the workspace need a customer-managed key?**
It is not mandatory. Anthropic strongly recommends one for any workspace that uses customer-owned storage. It is a separate decision from the bucket's own KMS key, so find out what a customer-managed key adds beyond that key before you choose.